An account manager receives an email that describes a bushing in words, with sizes and material but no drawing. The customer wants a firm price today, and he asks Claude to send one.

In the rfq-to-quote skill of Claude for Manufacturing, this is path A of the design step: text specs only. The estimating model is built from the text and every dimension is labelled `from_text`. The result is a ROM, a rough order of magnitude, and never a firm quote. On the customer document it appears as budgetary, with nothing about how it was estimated. The skill has Claude decline to send a path A line as a firm quote, because a firm quote needs a drawing, and when the drawing arrives it re-runs step 7.